# Questions about changing content with Claude Code hooks

Most Claude Code hooks, the handlers that run at lifecycle events, allow or block an action. A few can alter or supply content.

**Can a hook change the arguments of a tool call?**
Yes. A `PreToolUse` hook returns `updatedInput` directly under `hookSpecificOutput`, and those arguments replace the originals before the tool runs. A `PermissionRequest` hook does it with `updatedInput` placed inside its `decision` object.

**Can a hook change what a tool returned?**
A `PostToolUse` hook can, through `updatedToolOutput`. Limits apply in a Cowork cloud session.

**Can a hook rewrite the prompt a user submitted?**
No. The prompt stays intact, and a `UserPromptSubmit` hook can only add `additionalContext` next to it.

**Can a hook change Claude's reply as it appears on screen?**
A `MessageDisplay` hook can swap the displayed text:

```json
{
  "hookSpecificOutput": {
    "hookEventName": "MessageDisplay",
    "displayContent": "Replacement text for the screen"
  }
}
```

The effect is limited to the display. The original remains in the transcript, and Claude continues to see the original.

**Can a hook answer an elicitation form during MCP tool execution?**
`Elicitation` and `ElicitationResult` hooks return two fields in `hookSpecificOutput`: `action`, which is accept, decline, or cancel, and `content`, which holds the form field values. A top-level `decision: "block"` is another way to decline.